Sometimes a calendar attendee's email matches no contact in Salesforce, which leaves a call log without a person to attach to. Three ways forward appear in a Claude Academy example on logging sales calls: add a new contact record, record the activity against the Account only, or skip the meeting. In that example, Claude in Chrome (the browser extension for paid plan users) flags the unmatched meeting as needing input and puts those choices to the user.